**Q: Why can't schools just tackle problems like struggling students with one nationwide approach?**

Anthropic's case study on Panorama, a K-12 education company that builds tools on Claude, points to the number of separate districts. It states that 14,400 school districts operate independently, so there is no centralized approach to addressing widespread educational challenges. The case study also describes a problem inside districts: critical data exists in numerous disconnected systems. That fragmentation, it says, creates barriers to identifying struggling students and to providing them with timely support.